A department head at a publishing house must tell his team, in one short note, what a new desktop AI tool can actually do. He needs a complete list he can repeat accurately.

Anthropic's Claude Cowork product guide lists six key capabilities for Claude Cowork. Local file access reads from and writes to files on the machine directly. Sub-agents break large tasks into pieces and run them in parallel. Real deliverables are Excel files with working formulas, PowerPoint decks and formatted documents. Long-running work continues for as long as a task takes, with the user keeping the app open. Scheduled tasks are saved once and run on demand or on a cadence. Projects group related tasks into a workspace whose files, context, instructions and memory persist across sessions. His note can give one line to each of the six.